**Downloading a file that code execution created**

*Claude generated a file in the sandbox and I have its file ID. How do I fetch it? Our team uses several languages.*

Files that the Claude API's code execution tool creates in the Files API are retrieved with `GET /v1/files/{file_id}/content`. The CLI and each SDK expose that endpoint under these names:

| Client | Call |
| --- | --- |
| CLI | `ant files download` |
| Python, TypeScript, Ruby | `client.files.download()` |
| C#, Go | `client.Files.Download()` |
| Java, Rust | `client.files().download()` |
| PHP | `$client->files->download()` |

Note the capitals in C# and Go, and the parentheses after `files` in Java and Rust. These files remain in the Files API until you delete them.